**I assumed label reason `too_large` in Inference hooks meant the upload broke our size limit, and that `encrypted` catches every protected file. Is that right?**

Neither assumption holds. These are reasons under `sensitivity_labels.type` `unreadable` in a file frame, which Anthropic sends your AI security server for uploads under file checks (beta, Claude Enterprise organizations only).

`too_large` concerns the Microsoft Purview label data, or the structure holding it, taking more than the label read allows. Your organization's file size limit plays no part.

`encrypted` tells you the file is encrypted or rights-protected, but some such files don't produce that reason. A rule keyed on it won't catch all of them.

`legacy_binary` is easy to misread too. It marks an older binary Office file from which no label could be read. When an old file has a readable label, you get `found`.